The maintainer of an open-source project receives a contribution that adds a library she has never heard of. Several questions come up at once. Could it contain something malicious? Is anyone still looking after it? Do its licensing terms fit her project?

The Socket MCP server, a dependency-scanning plugin in the Claude marketplace built on the Model Context Protocol (MCP), covers these questions. According to its listing, it automatically evaluates packages in four areas:

- Vulnerabilities and malware
- Supply chain risks
- Code quality and maintenance
- License compliance

Her worry about malicious content falls under the first area, her question about upkeep under the third, and her licensing question under the fourth. Supply chain risk is evaluated too, though she had not thought to ask about it. The evaluation takes place inside her Claude chat.